`resumeDropsTurn` is a string option in the TypeScript Agent SDK that works together with `resumeSessionAt`, the option that resumes a session at a given message UUID. It holds the prompt UUID of the turn that such a truncating resume intends to discard. If the discarded range contains anything not attributable to that turn, such as absorbed queued messages or task notifications, Claude Code refuses the resume and its rejection message names the `--resume-drops-turn` flag. Only Agent SDK resumes and print-mode resumes read this pair of options. It requires Claude Code v2.1.223 or later.

```typescript
const options = {
  resume: sessionId,
  resumeSessionAt: messageUuid,
  resumeDropsTurn: discardedPromptUuid,
};
```